Recalculating cost basis for only some assets in TRES Finance means giving the `triggerCostBasis` mutation an array of asset class IDs, so those IDs have to be found before the mutation is sent. The tres-cost-basis skill handles this with a preliminary lookup that can return each ID next to its symbol and name. Either `assetBalance` or `assetClass` serves for the lookup, and the latter looks like this:

```graphql
assetClass(limit: $limit) { results { id symbol name } }
```